**Writing a server entry into a plugin's MCP config**

The endpoint for a server entry should come from the `url` field returned by `search_mcp_registry`, the MCP directory search tool. An entry named `github` with type `http` looks like this inside an `mcpServers` wrapper:

```json
{ "mcpServers": { "github": { "type": "http", "url": "https://api.githubcopilot.com/mcp/" } } }
```

That is the wrapped format, and the unwrapped format is supported as well. Both the example and the guidance come from the cowork-plugin-customizer skill of Anthropic's cowork-plugin-management plugin.